**Our help desk wants to know what people will actually see when Inference hooks block them. Is it a generic error? And is there a record afterward?**

Users get a blocked-by-policy message with two parts. First comes the reason for that particular request, taken from the `deny_reason` field in the verdict returned by your AI security server, the HTTPS service that allows or denies governed requests. After it comes a standing message set by your administrators, such as who to contact or where to ask for an exception. When no standing message has been configured, a built-in default tells the user to get in touch with their administrators.

There is a record too: every denial is logged in your Claude Enterprise organization's Activity Feed.